Priya leads account management at a logistics firm on a Claude Team plan. She built a Claude plugin that drafts renewal emails, and she wants colleagues to have it without walking each one through rebuilding it.

On a Claude Team or Enterprise plan, a person who created or uploaded a plugin has two ways to get it to others in the same organization. The first is **Share**, which gives the plugin directly to specific people she names. The second is **Publish to org**, which sends the plugin to the organization's library, where an Owner decides who can find and install it.

If Priya only wants her four account managers to have the plugin, she shares it with them herself. If she wants to reach the whole firm, she publishes it, and the choice of who finds and installs it then rests with an Owner.